**How do I stop my agent from picking up MCP servers I didn't pass in?**

*I want my Python Agent SDK app to use the servers I configure in code, not whatever is in the project or on my account.*

Set `strict_mcp_config=True` in `ClaudeAgentOptions`. The session then uses the servers passed in `mcp_servers` and ignores the project's `.mcp.json`, user settings, plugin-provided MCP servers, and claude.ai connectors. The option defaults to `False` and maps to the CLI flag `--strict-mcp-config`.

`mcp_servers` itself (default `{}`) takes either a dict of MCP server configurations or a path to a config file:

```python
from claude_agent_sdk import ClaudeAgentOptions

options = ClaudeAgentOptions(
    mcp_servers="config/servers.json",
    strict_mcp_config=True,
)
```